Subprocessor, SCC (standard contractual clause) and breach-notification issues can be buried in a DPA, a data processing agreement, that a vendor contract links by URL. One way to catch them is a handoff to `/privacy-legal:dpa-review`, available if privacy-legal is installed. The alternative is for Claude to fetch the document and read it inline before Step 3's data-protection analysis is completed. Both offers are written into vendor-agreement-review, the commercial-legal skill in anthropics/claude-for-legal, which says that it "only flags at the gate" the issues the dedicated skill is built to catch.